# Troubleshooting: Claude Code commands that won't run over Remote Control or in a cloud session

Claude Code declines some actions because of the route a request took to reach the session. The four messages below all come from that kind of restriction.

**Symptom:** The message contains `didn’t start. To run it, type it yourself`, or reads `/subtask only runs when you type it yourself in this session`.

**Cause and fix:** You have hit a Remote Control limitation. Enter the command yourself, either in the terminal or in the Claude mobile app.

**Symptom:** A cloud session reports `/plan didn't start. Type it yourself in a session that only your account can send to`.

**Cause and fix:** `/plan` needs a session that only your account can send to. Open https://claude.ai/code, start a new session, and type `/plan` in it.

**Symptom:** You pick a custom output style and see `Custom output styles can't be selected over Remote Control or from a relayed message`.

**Cause:** Selecting a custom output style is unavailable through two routes, Remote Control and relayed messages, and your request came through one of them.

**Symptom:** A restart is refused with this text:

```
Can't restart while Remote Control is connected. To use the installed version, exit and start Claude Code again, then run /resume.
```

**Cause and fix:** An active Remote Control connection blocks the restart. To get onto the installed version, exit Claude Code, launch it again, and run `/resume`.

The first two symptoms are easy to confuse. For the Remote Control limitation, what changes is where you type the command. The `/plan` message in a cloud session calls for a new session.